**What can I change on a live environment-variable credential without archiving it? I need a new key value, and the secret should stop going into request bodies.**

Both changes work as in-place updates. A Claude Managed Agents (beta) vault credential lets you update its secret values and `display_name`. Environment-variable credentials also allow updating `injection_location`, which controls whether the secret is substituted into request headers, bodies, or both. To turn off body substitution, send:

```json
{"injection_location": {"body": false}}
```

On update the fields merge individually, so `header` stays as it was. At least one location must remain enabled, or the request returns 400. Archiving and recreating is only needed for the immutable fields: `mcp_server_url`, `secret_name`, `token_endpoint` and `client_id`.